**Get Review Item URL on Claude Platform on AWS**

`https://aws-external-anthropic.$AWS_REGION.api.aws` is the host that serves Get Review Item on Claude Platform on AWS. Get Review Item is the beta Compliance API endpoint that returns a message Anthropic flagged for your organization to review. The full address is:

```bash
https://aws-external-anthropic.$AWS_REGION.api.aws/v1/compliance/review/items/$ITEM_ID
```

The host is regional, so `$AWS_REGION` supplies the AWS region inside the domain name. The path after it, `/v1/compliance/review/items/$ITEM_ID`, matches the one used at `api.anthropic.com`, with `$ITEM_ID` set to a message ID such as `msg_...`.